**Where do I import `BetaBrowserNavigateInput` from, and what else gets handed to a driver member?**

The import location depends on the language. Python keeps the browser toolset's input types in `anthropic.types.beta`, and TypeScript keeps them in `@anthropic-ai/sdk/resources/beta`.

```python
from anthropic.types.beta import BetaBrowserNavigateInput
```

```typescript
import type { BetaBrowserNavigateInput } from "@anthropic-ai/sdk/resources/beta";
```

A driver for Claude's browser use tool is a subclass of `BetaAbstractBrowserToolset20260801`, and its members are the browser actions it implements. Every member receives two things: the call context, and that member's input as a typed object. `BetaBrowserNavigateInput` is one such input type. The browser toolset class is in beta in both the Python SDK and the TypeScript SDK.